**`workflow_run` events carry no usage**

`workflow_run` events in Claude Managed Agents (beta) describe a dynamic workflow run's status, such as `workflow_run.status_running` and `workflow_run.status_ended`, and contain no usage figures. The consumption is still counted: every model request the run makes adds to the session's usage and counts toward the session's budget. For numbers at a finer level than the session, look at the run's threads, because each of them reports its own `usage`.